**Decision Guide: Does the Chatway Plugin for Claude Fit Your Support Setup?**

A team considering "Omnichannel Customer Support - Chatway," a plugin in the Claude marketplace, can compare its own setup with what the plugin's listing states. Three questions cover the main points.

*What platform runs your website?* The listing names Shopify, WordPress and Wix as platforms it works with, and it adds that it works with any website. A store on Shopify and a site built on some other platform both fall within that claim.

*Where do your customers contact you?* Per the listing, the shared inbox brings together five channels: email, Instagram DMs, Facebook Messenger, WhatsApp Business and live chat on a website. A business whose customers use these channels would reply to all of them from that one inbox. Channels outside these five are not named in the listing, so a team that depends on another channel would need to check separately.

*Which helpdesk features do you need?* A helpdesk is the software a support team uses to receive and manage customer requests. The listing says Chatway's customer service helpdesk comes with a built-in AI chatbot, ticketing, automations and mobile apps. Ticketing generally means tracking each customer request as its own record.

Each of these answers is a claim made in the Chatway listing on the Claude marketplace.